Questions such as which invoices are unpaid or overdue, how expenses divide by category, what monthly recurring revenue (MRR) and churn look like, or what came in as revenue and went out in refunds, fees and payouts can be put to Claude directly. The plugin that lists these topics as ones it handles is Windsor.ai for Finance, made by Windsor.ai.